**Common area settings endpoints in the Zoom Phone API**

`getCommonAreaSettings` reads a common area's settings in the Zoom Phone API with a GET on the area's `settings` path. Three further operations act on one setting, chosen by `{settingType}`: POST adds it, PATCH updates it and DELETE deletes it. The operation IDs vary in capitalization, as the Zoom plugin's Phone reference in Anthropic's knowledge-work-plugins repository shows:

```
GET    /phone/common_areas/{commonAreaId}/settings                getCommonAreaSettings
POST   /phone/common_areas/{commonAreaId}/settings/{settingType}  AddCommonAreaSetting
PATCH  /phone/common_areas/{commonAreaId}/settings/{settingType}  UpdateCommonAreaSetting
DELETE /phone/common_areas/{commonAreaId}/settings/{settingType}  deleteCommonAreaSetting
```